**Q: Hi! First day with Claude in Java. I was going to paste my key into a string constant just to get going on my laptop. Is there a more standard way to build the client?**

Yes. The Anthropic Java SDK's default constructor call reads credentials from your environment, and it is the preferred choice for local development:

```java
import com.anthropic.client.AnthropicClient;
import com.anthropic.client.okhttp.AnthropicOkHttpClient;

AnthropicClient client = AnthropicOkHttpClient.fromEnv();
```

Set `ANTHROPIC_API_KEY`, set `ANTHROPIC_AUTH_TOKEN`, or sign in with `ant auth login`, and your code needs no hardcoded key. Watch the two packages: `AnthropicClient` is imported from `com.anthropic.client`, while `AnthropicOkHttpClient` comes from `com.anthropic.client.okhttp`.